To get an Owner-issued setup token into the cluster for a Claude Enterprise MCP tunnel on Helm, read it without echo using `read -rs TOKEN` and pipe it to `kubectl`, which stores it in a Secret called `tunnel-setup`. The first line below clears out an earlier Secret of that name. Installs not named `mcp-tunnel` use their own name in its place.

```bash
kubectl -n mcp-tunnel delete secret tunnel-setup --ignore-not-found
(
  printf 'Setup token: '; read -rs TOKEN; echo
  [ -n "$TOKEN" ] && printf %s "$TOKEN" |
    kubectl -n mcp-tunnel create secret generic tunnel-setup \
      --from-file=setup-token=/dev/stdin
)
```